**How do I tell the Anthropic Terraform provider which organization is mine, and where do I find the value it wants?**

Set the `organization_id` argument in the `provider "anthropic"` block. The value comes from Organization settings in the Claude Console. The README of the Anthropic Terraform provider shows the block with an all-zero placeholder, which you replace with your own organization's ID:

```hcl
provider "anthropic" {
  organization_id = "00000000-0000-0000-0000-000000000000" # From Organization settings in the Claude Console
}
```

You also need to set up a credential, such as a workload identity federation profile, an `ant` CLI login or an Admin API key, before running `terraform init` and `terraform apply`.